**I fire two toasts from my Claude Code mod and watch the top right corner for boxes, but see none. I'm on the classic renderer. Are toasts broken there?**

They work, but you're watching the wrong spot. The classic renderer shows a toast as a single line at the right under the prompt, beginning with the mod's name, not as a box at the top right. Your second `$.ui.toast` call can also take the place of the first. The debug log then has an extra line for the older toast, ending `gave way, cut short` if it was already showing or `gave way, unseen` if it never appeared. To get both messages seen, combine them in one toast.